Teams that want to orchestrate Claude-powered AI agents across the whole software lifecycle inside GitLab are pointed to one named product. In GitLab's Claude Marketplace listing, that role belongs to GitLab Duo Agent Platform. The listing pairs it with a second product, GitLab Orbit, which it says keeps those same agents grounded in project context.